# Design Note: Governing Claude's Self-Verification

This note describes the controls around a feedback loop, the practice in Claude Academy's AI-native SDLC playbook in which Claude runs tests, a build, or a screenshot comparison on its own work before a person reviews it.

**Instruction.** Verification becomes part of the definition of "done" through a line in CLAUDE.md, the file of instructions for Claude: "Run the tests before reporting a task complete, and show the output."

**Enforcement.** Two things are enforced. One is that verification happens before a task is reported done. The other is that the agent is blocked from editing test files during a fix. Where the organization wants these guaranteed, both are implemented as hooks.

**Evidence.** The record consists of what Claude ran and pasted: the literal output of `make test`, the build log, or the screenshot diff. The evidence therefore comes from the toolchain.

**Logging.** The evidence is kept in two places, the session transcript and the check run on the pull request (PR). The reviewer and any later auditor can both see it there.

**Telemetry limits.** The OpenTelemetry export is not a third copy by default, because it leaves out prompts, responses, and tool output. An organization whose observability stack needs the verification evidence as well should review the content logging settings. Two cautions apply to those settings: they can capture sensitive data, and they can truncate long output.

**Approval.** The code owner reviewing the PR approves the change. Since the mechanical evidence arrives attached, that reviewer can concentrate on the intent of the change and the risk that it carries.